**Receiving or sending raw audio and video in a Zoom meeting on Linux**

Whether a Linux app needs to pull raw media out of a Zoom meeting or push its own media in, the Zoom plugin's Meeting SDK guide has a matching example. Subscribing to raw audio/video streams is shown in GetRawVideoAndAudioExample, while API-based access to raw data is shown in GetRawVideoAndAudioAPIExample. To act as a virtual camera or mic carrying custom video and audio, look at SendRawVideoAndAudioExample. Raw data combined with RTMS integration appears in SendRawVideoAndAudioWithRTMSExample.